Getting per-session Claude Managed Agents (beta) sandboxes onto a prepared Kubernetes cluster takes an install followed by a preflight check. The check is explained in the Kubernetes install guide kept in the GitHub repository `anthropics/anthropic-cli`. The install is one Helm command that reads `cma-values.yaml`, targets the namespace `cma` and pulls version 0.1.2 of `cma-sandboxes`:

```bash
helm install cma oci://us-docker.pkg.dev/anthropic-public-registry/sandboxes/charts/cma-sandboxes --version 0.1.2 --namespace cma -f cma-values.yaml --wait
```